Copying the answer-printing branch of a stream handler to show reasoning calls for two edits, not one. In the Claude API TypeScript SDK, both kinds of content travel in `content_block_delta` events, but they differ in delta type and in field name. The answer uses `text_delta` with `event.delta.text`, while thinking is read from `event.delta.thinking` on deltas of type `thinking_delta`.

```typescript
case "content_block_delta":
  switch (event.delta.type) {
    case "thinking_delta":
      process.stdout.write(event.delta.thinking);
      break;
    case "text_delta":
      process.stdout.write(event.delta.text);
      break;
  }
  break;
```